A billing specialist spends days on one kind of task: reading records, matching them against insurer rules and confirming the codes. He doubts that a general AI tool would grasp the details or show its reasoning. Anthropic makes a specific claim about Claude on its healthcare solutions page, under the heading "Powerful and contextual." According to Anthropic, Claude understands the complexity of medical coding, payer rules and clinical decisions. Payers are the parties, such as insurers, that process claims. The method Anthropic describes has two parts: Claude reviews an organization's records and policies, then shows where its answers came from. On time saved, Anthropic's wording is "Work that took days now takes minutes," which is the company's claim about Claude.